A project lead has three building models due the same week, each open in its own running copy of STAAD.Pro. She needs data extracted from all three and would rather not handle them strictly one after another.

The OpenSTAAD MCP Server, Bentley Systems' plugin that lets Claude interact with STAAD.Pro models, has a feature called multi-instance support. An instance is one running copy of STAAD.Pro. The server connects to multiple running STAAD.Pro instances simultaneously, and the purpose is to parallelize tasks across models, so work on several models can proceed side by side.

For her week, that means adding the plugin from the Claude marketplace, leaving all three STAAD.Pro instances running, and asking Claude for the data extraction across the models. The server requires STAAD.Pro to be installed locally.